**What does the Reports reference in the Zoom plugin's rest-api skill cover?**

It documents the Zoom REST API endpoints for getting meeting statistics, usage reports and analytics data. The file is `skills/rest-api/references/reports.md`, part of the rest-api skill in the partner-built Zoom plugin, a Claude plugin for planning, building and debugging Zoom integrations. That plugin lives in the GitHub repository anthropics/knowledge-work-plugins.

Five endpoints are listed: daily usage, meeting participants, meeting details, webinar participants, and active/inactive hosts. The file also gives two sample JSON responses, names the required scope `report:read`, and links to Zoom's API reference at https://developers.zoom.us/docs/api/rest/reference/zoom-api/methods/#tag/Reports.